**Q: In Claude Code, `checkup` is just another name for `/doctor`. If I put the alias in `skillOverrides`, does it reach the actual skill, or must I use the real name?**

In two places the alias does reach the skill: managed settings, which your organization deploys, and files passed with the `--settings` flag. There, a `skillOverrides` key on a bundled skill's alias also applies to the skill itself. `skillOverrides` is the setting that hides or collapses skills by name, so this entry in either kind of file applies to `/doctor` as well:

```json
{
  "skillOverrides": {
    "checkup": "off"
  }
}
```

The value `"off"` means that Claude doesn't see the skill and that it is hidden from `/` autocomplete.